# The Web Fetch Tool on Claude Platform: An Overview

The web fetch tool gives Claude access to live web content. With it, Claude can retrieve the full content of a specified webpage or PDF document and use that material in its context. Claude determines when a fetch is warranted by looking at the prompt and at the URLs available to it. After the content arrives, Claude analyzes it and writes a response, optionally with citations.

Web fetch belongs to the category of server tools, which are tools that the Claude API runs itself. The fetch happens during the request, and the API places the results into the conversation. The developer's application executes nothing for the fetch and sends back no `tool_result` block for it.

What comes back depends on the kind of resource. For a URL that serves a webpage, the API retrieves the full text content. A PDF is returned as base64-encoded data, and the API processes it as it would a PDF attached directly to the request.

How the tool gets switched on depends on the product:

- **Messages API:** the developer adds a `web_fetch` tool to the request's `tools` array.
- **Managed Agents:** web fetch is already on by default in the agent toolset, but `max_uses`, `citations` and `cache_control` are not available there.

One limit shapes which pages are reachable in practice. Web fetch currently does not support websites that are dynamically rendered with JavaScript, so content that only appears after scripts run calls for a different tool. That alternative is the browser use tool, a client tool in which the application drives a real browser.